**fibery-architect and fibery-health compared**

The Fibery plugin for Claude includes two components, fibery-architect and fibery-health. Both deal with Fibery workspaces and Spaces. A Space is the unit that fibery-architect builds for a process, and the workspace is where that building takes place. The plugin's marketplace listing describes a different job for each component.

| | fibery-architect | fibery-health |
|---|---|---|
| Main action | Designs and builds, or changes | Checks health |
| Works on | A new Space for any process, or a Space the team already runs | A Fibery workspace or a Space |
| Named topics | Databases and fields, links to existing databases, workflows | How the workspace or Space is built |

According to the listing, fibery-architect produces a ready-to-run Space and does so directly in the connected workspace. Its job is not limited to new work, because it can also change a Space that a team is already running.

The description of fibery-health centers on inspection. When it examines how a workspace or Space is built, the items it looks for include Spaces and databases that are copied, test or empty. It also looks for missing descriptions, status kept in selects, wrong state types and twin select options.

Databases appear in both descriptions, in different roles. For fibery-architect, they are something to design and build along with their fields, or something that already exists and can be linked to. For fibery-health, they are something to check for copies, tests and empty ones.